Three weeks into designing a booking app for his climbing gym, Tomasz is tired of repeating himself. He settled on rounded cards and a sparse layout early on, and he wants the next screen to follow those decisions without explaining them all again.

According to its listing in the Claude marketplace, the Subframe plugin handles this in two ways. First, Subframe learns the user's preferences. Second, it has design documents, which record the user's design decisions so that new screens build on them. In Tomasz's case, the choices about cards and layout are the kind of decisions a design document would hold, and a later screen such as a class schedule would build on that record. These are the listing's claims about Subframe, a visual design tool built on HTML and CSS that runs a design canvas in chat.